Late on a Friday, Ben found the check on his pull request titled **repo/change_risk reached its run limit**. Two other evaluations on the same pull request had already passed, and he wanted to retry the stuck one.

The check is Claude Approvals, which reports on GitHub pull requests who still has to approve. The title carries the name of the classifier concerned, and it can also read **A classifier reached its run limit**. In both cases there are two ways to try again. Ben can push a change to the diff, or he can post this comment:

```
@claude approvals rerun
```

The comment carries a risk that he weighs first. A rerun can discard every classifier's result, and that includes the passing ones, so the two results he already has may be lost along with the stuck one.